**`5xx` responses for introspection failures in an MCP server**

A `5xx` status is the correct answer from a Model Context Protocol (MCP) server when the authorization server's token introspection endpoint can't be reached or returns an error. Sending a `401` would make the client sign the user in again. The rule also covers the case where the introspection endpoint itself replies `401`. That reply means the authorization server rejected the MCP server's own credentials, so the client should still see a `5xx`.